# How to Apply the Distribution Design Principles to a Slash Command

The command-development skill in the plugin-dev plugin (repository anthropics/claude-plugins-official) gives five Distribution Design principles for Claude Code slash commands shared through marketplaces: Universal, Self-contained, Graceful, Forgiving and Helpful. The steps below take them in order.

**1. Make it universal.** The command should work across platforms and environments. The skill's `marketplace-considerations.md` file marks a bare `pbcopy` call as bad because it is macOS-specific, and shows detection instead:

```markdown
if command -v pbcopy > /dev/null; then
  pbcopy < file.txt
elif command -v xclip > /dev/null; then
  xclip -selection clipboard < file.txt
elif command -v clip.exe > /dev/null; then
  cat file.txt | clip.exe
else
  echo "Clipboard not available on this platform"
fi
```

**2. Keep it self-contained.** Depend on as little as possible and state the requirements clearly. The guidance's example checks for each required tool before continuing:

```markdown
for tool in git jq node; do
  if ! command -v $tool > /dev/null; then
    MISSING_DEPS="$MISSING_DEPS $tool"
  fi
done
```

**3. Degrade gracefully.** When a feature is unavailable, the command should carry on in reduced form. In the guidance's example, a command detects `gh` and `docker`, offers full functionality with GitHub integration when `gh` is present, and falls back to reduced functionality otherwise.

**4. Be forgiving.** Anticipate the mistakes that users will make and handle them.

**5. Be helpful.** Give clear errors, choose good defaults and write excellent documentation. The dependency example does this for errors: when tools are missing, it names them, lists installation links and tells the user to install them and try again.